**How to Get Data Into tax-season-organizer, Including From an Unlisted Tool**

These steps apply to the tax-season-organizer skill in Anthropic's small-business plugin, which compiles quarterly tax estimates and 1099 packages as prep material for a US owner's accountant. A connector is the link that lets the skill read data from another tool.

1. **Check whether the tool is documented.** The file `reference/connector-queries.md` describes how to pull data from PayPal, Square and Stripe and from each supported ledger: MYOB, NetSuite, QuickBooks, Xero and Zoho Books. The vendor-level fallback is described there too.

2. **Treat the named connectors as a starting set.** The skill calls them "the tested paths, not a wall." An owner can ask for a tool that is not listed or not connected.

3. **Use `build-connector` for anything else.** When the owner wants such a tool in this flow, the skill tells Claude to offer `build-connector`. It looks in the connector directory first and connects through Zapier otherwise. It never hand-builds against a raw API.

4. **Expect the same controls afterward.** Once the connection exists, the new tool joins the skill like any other optional connector and falls under the same approval gates.

5. **Consult the known failure modes.** `reference/gotchas.md` lays out common failures as Good / Bad patterns.

6. **Look at a worked case for the mode in use.** For an estimated payment, the example is `reference/examples/quarterly-estimate.md`. For contractor reporting at year end, it is `reference/examples/year-end-1099.md`.